**If one picture in my Claude request forbids resizing, won't my giant brand logo in the same message get rejected too?**

No. Each image block is checked only against its own `oversized_image` value, found in that block's `transformations` object. Mark the screenshot you'll click on with `"error"` and leave the logo unmarked, which defaults to `"downsize"`:

```json
[
  {
    "type": "image",
    "source": { "type": "base64", "media_type": "image/png", "data": "..." },
    "transformations": { "oversized_image": "error" }
  },
  {
    "type": "image",
    "source": { "type": "base64", "media_type": "image/png", "data": "..." }
  }
]
```

In that Messages request, only the first image triggers a rejection if it would be resized; the logo is scaled down automatically, within the API's hard limits.